Hannah leads a platform team of thirty engineers, and her current method for standardizing Claude Code is a wiki page asking everyone to copy some settings. Half the team has drifted from it. She wants one set of rules that arrives with the environment and outranks individual preferences.

Her team already works in a dev container, which is a convenient place to apply organization policy because the same image and configuration run on every engineer's machine. On Linux, Claude Code reads `/etc/claude-code/managed-settings.json` and applies it at the highest precedence in the settings hierarchy. Hannah can copy that managed settings file into place from the Dockerfile.

One limit matters: anyone with write access to the repository can change or remove that Dockerfile step. Server-managed settings are the way to keep policy out of the repository.